On a cluster that carries both IPv4 and IPv6 traffic, the maintainer of a subtitle-timing agent confirmed that outbound IPv4 connections fail. Its offline sandboxes refuse to start anyway.

In self-hosted Claude Managed Agents on Kubernetes, a sandbox whose `egress.mode` is `closed` or `gateway` probes the internet over both IP versions before it starts. The targets are `1.1.1.1` and `2606:4700:4700::1111`, on TCP ports 53, 80, and 443. One successful connection fails the check, so the network plugin must enforce policies for IPv6 as well as IPv4.

The maintainer can try the IPv6 address from a running sandbox pod in which no session has run a command:

```bash
kubectl -n cma exec <pod-name> -c worker -- nc -z -w 3 2606:4700:4700::1111 443 && echo reachable
```

If it prints `reachable`, the startup check would fail. An error about the pod or about `nc` means that the test didn't run.